Before each release, Jonas pastes a long checklist prompt from a notes file into Claude. Releases happen whenever the work is ready, so no fixed timetable suits him. He just wants the prompt stored somewhere he can launch it with a click.

The **Manual** schedule option for a local scheduled task in Claude Code Desktop does this. A Manual task has no schedule and runs only when he clicks **Run now**, which makes it useful for saving a prompt to trigger on demand.

Jonas can choose **Manual** in the full-page form for a new local task. If he creates the task in the **New scheduled task** dialog with **Only on this computer** turned on, he switches to **Manual** afterward in the task's **Edit** form. On release day he opens the task's detail page and clicks **Run now**. Local scheduled tasks require Claude Desktop 1.1.5368 or later.